**Is the environment for Agent Skills identical on claude.ai and the Claude API?**

Not for packages and network access. Skills run in a code execution environment that offers filesystem access, bash commands, and code execution, but the limits depend on the platform. On claude.ai, a Skill can install packages from npm and PyPI and can pull from GitHub repositories. On the Claude API, the environment has no network access and no runtime package installation. A Skill that fetches a GitHub repository or installs an npm package as it runs is therefore relying on something that claude.ai allows and the Claude API doesn't. List required packages in `SKILL.md`, the Skill's main instruction file, and verify that they're available.